An operations coordinator at a logistics firm wants to leave Claude Code working through spreadsheets on her desktop and check in from her phone. Turning on the remote connection produces "Unable to determine your organization for Remote Control eligibility". She starts drafting a ticket to IT, assuming her account was set up wrong.

There is a quicker fix to try. Remote Control is the Claude Code feature that lets claude.ai/code or the Claude mobile app drive a session running on your own machine. This particular error means that the account information Claude Code has cached is stale or incomplete. Signing in again refreshes that information, so she runs the following command:

```bash
claude auth login
```

With the cached details refreshed, she can try Remote Control again.